Sitting on the local disk does not earn a remotely served skill the trust given to filesystem skills. A host stores cached copies of Model Context Protocol (MCP) skills outside all the paths it scans for local skills. Even once the host has restarted or the server is no longer connected, those copies still need explicit per-skill approval from the user before they can cause code execution on the host. Deleting them when the user removes the server is recommended. SEP-2640, the MCP Skills Extension created 2026-04-23 with Final status, describes this as cache isolation and durable origin.